Four kinds of identifier sit in a crowdfunding platform's notes, and the developer automating Claude's Slack setup keeps mixing them up. The Claude Tag API (beta, limited to Claude Enterprise organizations) gives each kind its own job. Slack's IDs, like `T01ABCD2EFG` for a workspace and `C05HJKL6MNP` for a channel, are filters for listing channels. Updates take the API's own IDs: `slch_` for a channel and `slws_` for a workspace.

To turn a Slack pair into a channel ID in Python:

```python
client = anthropic.Anthropic()

page = client.beta.organization.claude_tag.slack_channels.list(
    slack_workspace_id="T01ABCD2EFG",
    slack_channel_id="C05HJKL6MNP",
)

for channel in page.data:
    print(channel.id)
```

The printed ID starts with `slch_` and is worth storing for `slack_channels.update`. For `slack_workspaces.update`, the `slws_` ID comes from List Slack Workspaces.